**How large a Claude Code subagent's context was when it finished**

A rough measure of a subagent's context size at completion comes from its last API request alone. Claude Code combines that request's input tokens, cache creation tokens, cache read tokens, and output tokens into a single figure. Treating the figure as the run's total usage would be a mistake, since nothing is summed over earlier requests. In OpenTelemetry exports it is the `total_tokens` attribute of the `claude_code.subagent_completed` event.